A reviewer on a language-learning startup's architecture call asks how Anthropic's multilingual numbers were produced. The developer, who had only copied the percentages, needs the test conditions.

The scores come from Global-MMLU, which extends the MMLU (Massive Multitask Language Understanding) test set to 42 languages. Anthropic's table shows English plus 14 other languages for four models: Claude Fable 5.2, Claude Opus 5.6, Claude Sonnet 5.6 and Claude Haiku 5.5. Testing is zero-shot, with no worked examples in the prompt.

Every score uses adaptive thinking at the `max` effort level. Questions that safety classifiers blocked or that went unanswered are excluded, at most 1.7 percent for each score.

The developer adds these conditions to her notes, along with how to read the figures: each is a percentage of the same model's English score, useful for comparing languages within one model and not for ranking models.